Tools for a local development environment, command-line tools, desktop application integrations and single-user, single-session scenarios can be served by an MCP server that runs as a subprocess of its client, with no network to configure. The transport for this is stdio, as recommended in Anthropic's MCP server best practices reference (mcp-builder skill, anthropics/skills repository). Log output from such a server belongs on stderr; the reference says it should not go to stdout.